A choir director's repertoire assistant quietly tidies old messages, fixing composer spellings in the stored chat, and it falls back to a different Claude model at busy times. After either event, reuse of the cached conversation drops from some point in the middle.

Both actions can cause a thinking block, a block holding Claude's earlier reasoning, to be dropped. On Claude Platform, a model switch or an edit to the history may remove a block, and the preserved thinking rules determine when that happens. A dropped block makes prompt caching miss on messages from that block on, while cached tools and the system prompt are kept. For the spelling fixes, the app can put the correction in the latest user message instead, since guidance added there keeps tools, system prompt and messages cached.